**Q: My MCP server ships on PyPI, not npm. All the examples I see for the MCP Registry use TypeScript. Do I need a totally different process?**

No. The overall flow for publishing a Model Context Protocol server to the MCP Registry with the `mcp-publisher` CLI is identical for PyPI, NuGet, OCI and MCPB packages and for npm packages.

One step changes: ownership verification. For npm, that step means adding an `mcpName` property to `package.json`. Each of the other package types has its own mechanism, so look up the one that applies to PyPI, use it in place of the `mcpName` edit, and then follow the remaining steps unchanged. Keep in mind that the MCP Registry is in preview, and breaking changes may occur before general availability.